Snyk Security, a plugin in the Claude marketplace, lists eleven tools in total. Six of them are its scanning and bill-of-materials tools, such as `snyk_code_scan` and `snyk_aibom`. The other five are these:

```
snyk_version
snyk_auth
snyk_logout
snyk_trust
snyk_send_feedback
```

Every tool name in the plugin's listing, including these five, begins with the prefix `snyk_`.